**Drawing a heat map, sparkline or game board from a mod**

For a game board, a sparkline, or a heat map in the terminal, a Claude Code mod should not build the picture out of many `Box` containers, one per cell. A single `Raster` element is the right tool. Because apps other than the terminal lack `Raster`, the mod's JavaScript `ui.render` hook needs a text fallback, chosen by looking at which app is drawing through `e.surface`.

```javascript
const { Text, Raster } = $.ui.resolve(e)
if (e.surface !== 'terminal') {
  return Text({ children: ['The heat map needs the terminal.'] })
}
// in the terminal, draw the grid with one Raster
```